# Troubleshooting: a streaming event, field or stop reason is missing in the Anthropic Python SDK

**Symptom.** Code expects an event, a usage field or a stop reason that the installed Anthropic Python SDK does not appear to support.

**First check.** Compare the installed version with the release that added the feature, using the cases below.

**No token estimate appears in thinking block deltas.** Estimated token counts in those streamed deltas belong to the thinking-token-count beta. Support for it was added in version 0.104.0 on 2026-05-21, so confirm both the version and that the request uses the beta.

**`system.message` streaming events are not supported.** The client gained support for them in 0.112.0 (2026-06-24). Do not confuse this with mid-conversation system blocks, which were added earlier, in 0.105.0 (2026-05-28).

**`usage.output_tokens_details` is absent.** It was also part of 0.105.0, the release that added custom file size caps.

**The stop reason `model_context_window_exceeded` is unrecognized.** A stop reason is the value that says why a response ended. This one was added in version 0.119.0 on 2026-07-23.

**Claude Managed Agents events stream as deltas, but threads do not.** These were separate releases. Event delta streaming arrived in 0.115.0 (2026-06-30), together with agent overrides, reverse pagination, vault credential injection scoping, and agent and deployment webhook events. Threads delta streaming arrived in 0.118.0 (2026-07-22), together with Managed Agents model effort and initial session events.

**Fix.** Upgrade to at least the version named for your case. Version 0.119.0 is later than every release listed in this entry and covers them all.